**I have a key from the Claude Console. Which field does it go in when I connect Claude Desktop on 3P to Claude Platform on AWS?**

Keys from the Claude Console don't work with this provider. Generate one in the AWS Console under **Claude Platform on AWS > API keys**. In the app's configuration window, set **Credential kind** to **Static API key** and enter that key in the **AWS API key** field, whose configuration key is `inferenceAnthropicAwsApiKey`.

This method suits trying the connection: everyone shares one long-lived key, so requests aren't tied to individuals. An exported configuration file holds the key in plain text, and deploying it puts the key on every device. For many devices, use AWS sign-in or a helper script that prints a short-term key.